An auction house's cataloging agent sometimes stops mid-lot, and the developer can't see why. Her listener watches for only one kind of tool request, the appraisal lookups that her own code performs.

Claude Managed Agents (beta) reports tool calls through three event types: `agent.custom_tool_use`, `agent.tool_use`, and `agent.mcp_tool_use`. A session can pause on a call for two reasons. The agent may have called a custom tool, which runs in your system, or a permission policy may require your confirmation.

The sequence is the same in both cases. Read the call's `evaluated_permission`, and if it is `ask`, send a `user.tool_confirmation`. Once a custom tool call is allowed, run the tool and send a `user.custom_tool_result`. The session continues after every blocking call is resolved, so the listener needs to watch all three event types, not only the custom one.